**Q: Is dictation a terminal-only thing, or does the Claude Code extension for VS Code have it too? Most of my work is in a Dev Container.**

The Claude Code VS Code extension supports voice dictation, and like the CLI it requires a claude.ai account. Your Dev Container is the obstacle: dictation is unavailable in VS Code Remote sessions, a group that includes SSH, Dev Containers, and Codespaces.

In those sessions the extension runs on the remote host, while your microphone is attached to your local machine. You can dictate when you use the extension in a local VS Code session, outside any Remote connection.